Partway through a morning of refactoring, a backend developer wonders whether his organization's HIPAA protections in Claude Code must be in place from the first second of a session, or whether they can arrive later.

They can arrive either way. The protections come from `hipaa-default`, a mod (a plugin whose behaviour lives in a hooks module) that ships inside Claude Code for organizations under HIPAA. It refuses calls from mods and settings hooks that an administrator blocked or denied, unless the code is the organization's own. The mod is seated, meaning put in place among the hooks, once the session knows its organization is under HIPAA. If the session knows that at launch, `hipaa-default` is there from the start. If the session learns it later, the mod is there from the moment it learns so.